**Errors from `callTool` that are not a `ProtocolError`**

`callTool`, the tool-running method of the Model Context Protocol (MCP) TypeScript client, can throw errors other than `ProtocolError`, the type used for rejected calls and output-schema mismatches. A closed connection and a timeout are two examples. The "Build an MCP client" tutorial (MCP docs, 2026-07-28) does not pass these to Claude as tool results. They end the current query, and the user sees the error. One line in the `catch` block makes the distinction:

```typescript
if (!(error instanceof ProtocolError)) throw error;
```